**Q: A web app I'm automating only reacts while a key stays pressed. Can Claude's browser tools keep a key down instead of just tapping it?**

Yes. The browser toolset in the Claude API's beta Messages reference includes an action named `hold_key` for this. Its input type is `BetaBrowserHoldKeyInput`. The action presses a key, keeps it down for a duration, and then releases it. It also accepts a key chord, meaning several keys held together.

There is no separate vocabulary to learn for it. `hold_key` uses the same key names as the browser `key` action, which supports names like "Return" and "Tab", and the same "+" syntax for chords, as in "ctrl+a".